Access to prior work was not what held back Anthropic's analytics agent; the limit was structure, or mapping a question to the right entity. Its data team reached this conclusion after accuracy shifted less than a point either way when the agent could grep thousands of dashboard, transformation and analyst-notebook SQL files. Transcripts confirmed the files were read before each answer. About 80% of missed questions had their answer in that corpus, yet having it there did not predict success. Months of roadmap changed direction after this experiment, described on June 3, 2026 as the team's most useful ablation.